**SDK spans versus API spans in Claude's OpenTelemetry beta**

SDK spans are OpenTelemetry spans that Claude's SDKs emit inside the application; they are in beta on the Claude API, Claude Platform on AWS, Amazon Bedrock, Vertex AI and Microsoft Foundry. API spans, also in beta, cover the Messages API and Managed Agents and go to destinations, on the Claude API and Claude Platform on AWS only. A destination is added through the Admin API or the Console. On Claude Platform on AWS, the choices are Amazon's gateway with SigV4 and IAM, or the Console.